The owner of a bicycle repair shop wants two things: to learn which rival sites show up beside hers in search results, and to look at information about a business, such as its reviews.

The OpenSEO plugin for Claude, found in the Claude marketplace, lists tools in both areas. For competitors and domains it names `find_serp_competitors`, `get_domain_overview` and `get_domain_keyword_suggestions`. SERP is short for search engine results page. For businesses it names `get_business_profile`, `get_business_reviews` and `get_business_updates`.

Her question about rivals lines up with the first group, and the OpenSEO listing names competitor research among the plugin's supported tasks. Her interest in reviews lines up with `get_business_reviews` in the second group, alongside the tools for a business's profile and updates.